**Getting a trashed personal skill back in Claude Code**

Recovering a personal skill that Claude Code moved away takes one folder move, and there is a deadline: do it before Claude Code deletes the folder. The destination is `~/.claude/skills/`, where personal skills are kept. The folder to move is inside a timestamped folder under `~/.claude/skills/.trash/`. For a skill folder named `deploy`, with `TIMESTAMPED_FOLDER` standing in for the actual folder name:

```bash
cd ~/.claude/skills/.trash/TIMESTAMPED_FOLDER
mv deploy ~/.claude/skills/
```